**I'm new to administering Claude for our agency. A colleague mentioned an analytics "breakdown" view. What do I click to get there?**

Start in the Claude government organization admin portal and go to **Usage > Analytics**. On the **Analytics** page, select **Breakdown**, the tab next to **Overview**. The **Breakdown** tab is in beta and shows usage and estimated spend by member, product, or model. Once it opens, pick a **First day** and a **Last day** that make a range of up to 31 days, choose your **Group by**, **Each row covers**, and **Sort by** settings, and click **Apply**. The page is meant for organization owners who want to see how their organization uses Claude.